**Q: I'm pretty new to GraphQL, and I'd love my coding agent to look up how Apollo recommends designing a schema instead of me hunting around. Can the Apollo GraphOS Tools server do that kind of lookup?**

Yes, that is the role of Docs Search, whose tool name is ApolloDocsSearch. It is one of three tools in Apollo GraphOS Tools, a hosted MCP server that appears in the Claude marketplace as GraphOS MCP Tools. With Docs Search, an agent can run queries across Apollo's documentation and turn up relevant guides, examples and best practices. The topics it is described as covering are GraphQL, GraphOS, schema design and deployment, so schema design questions fall directly within its scope.